**Exit code 2 keeps Claude's edits away from `.env`**

Ask Claude to add a comment to `.env`, and Claude Code can refuse the edit before it happens while telling Claude why, so it can adjust its approach. The mechanism is a script that checks the path against patterns such as `.env`, `package-lock.json` and `.git/`, prints its reason to stderr and exits with code 2. It is registered as a `PreToolUse` hook for the `Edit` and `Write` tools. Shell commands remain a way for Claude to alter the same files, so don't treat the hook as complete protection.